**Q: Hunting down every model reference in our repo by hand sounds tedious. Can Claude Code handle moving us to a newer Opus?**

It can. Inside Claude Code, enter this prompt in your project:

```text
/claude-api migrate this project to the latest Claude Opus model
```

Claude Code then migrates the project's code to the newer Claude model. If the project calls Claude in Amazon Bedrock on the `bedrock-mantle` endpoint, two things are worth checking. Use the latest Claude Code version, which `claude update` installs. And confirm access to the target model: Claude Opus 5.5 (`anthropic.claude-opus-5-5`) and Claude Opus 5 (`anthropic.claude-opus-5`) aren't marked Open on Bedrock, so review their criteria on the Amazon Bedrock model access page in the AWS console.